Any running jobs stop at the moment a new memory limit is applied for Claude Science (beta) in the Claude desktop app, so consider what is in progress before you continue. The limit goes up through a button with a label such as **Raise limit to 12 GB**, followed by a set of steps. Look for that button when the app displays **This analysis ran out of memory**.